Mei wrote a formatting script and wants it shipped inside her Claude Code plugin, running each time Claude changes a file. Her first draft pointed to a path in her own home directory, and she would rather refer to the copy inside the plugin.

A hook, which runs something automatically at a point in Claude Code's lifecycle, can reach the bundled script through `${CLAUDE_PLUGIN_ROOT}`. She saves this as `hooks/hooks.json` at the plugin root:

```json
{
  "hooks": {
    "PostToolUse": [
      {
        "matcher": "Write|Edit",
        "hooks": [
          {
            "type": "command",
            "command": "\"${CLAUDE_PLUGIN_ROOT}/scripts/format.sh\""
          }
        ]
      }
    ]
  }
}
```

After Claude writes or edits a file, the hook runs the plugin's `scripts/format.sh`. It finds the script by that path, so the folder name `scripts/` is only a convention. Mei could choose another folder name as long as the path in `command` matches it.